Months before her company adopted Terraform, Beatriz's colleagues uploaded a set of style instructions for Claude by other means. Now she is moving everything into configuration files and wants Terraform to take over the existing item instead of creating a second one.

The item is a Claude skill, a directory of files with a `SKILL.md` at its root, and the `anthropic_beta_skill` resource of the Anthropic Terraform provider supports import. An existing skill is imported by its skill ID with the `terraform import` command, which takes the resource address followed by the ID:

```shell
terraform import anthropic_beta_skill.example_beta_skill '<skill_id>'
```

Beatriz replaces `<skill_id>` with the real ID and `example_beta_skill` with the name of her own resource block. In that block she declares every file of the skill, because any new version contains only the files declared there.